Output styles change how Claude formats and phrases its replies in Claude Code, and a plugin can include them. Each is saved as `output-styles/<name>.md`. The example below, shipped in a plugin called `my-plugin`, shows up in `/output-style` as `my-plugin:terse`:

```markdown
---
name: terse
description: Answer in as few words as possible
keep-coding-instructions: true
---

Keep every reply short. Skip preambles and summaries.
```